After a two-week prototype, a game studio no longer needs the connection that let its build assistant query an in-house asset server. A developer shut down the software on the studio's side, but the connection still sits in the Claude Console, and he wants it properly retired.

That connection is an MCP tunnel, a Claude Platform feature in research preview that routes traffic to MCP servers in a private network. Retiring one is called archiving, and it requires the admin role in the organization. The steps in the Claude Console are:

1. Go to the **MCP tunnels** page at `platform.claude.com/workspaces/default/resources/mcp-tunnels`.
2. In the workspace picker in the sidebar, select the workspace that holds the tunnel.
3. Open the row menu for the tunnel.
4. Select **Archive**.

The tunnel stops accepting connections immediately, and the studio cannot reverse the action, because archiving is permanent.